Skills and custom commands in Claude Code can contain `!` shell commands, and version 2.1.290 changed how those are handled. A `!` shell command that contains raw control characters is refused, with tab and newline as the two exceptions. The refusal comes with a message that shows where the offending characters are in the command.